`actions: read` lets the Claude Code GitHub Action access GitHub Actions workflow runs, job logs and test results on the pull request where Claude is tagged. It has to be set in two places. First, in the workflow's permissions:

```yaml
permissions:
  contents: write
  pull-requests: write
  issues: write
  actions: read
```

Second, in the action's `additional_permissions` input:

```yaml
- uses: anthropics/claude-code-action@v1
  with:
    additional_permissions: |
      actions: read
```

With both in place, Claude can analyze CI failures and help debug workflow issues.